**`session.end` and the reason `unload`**

`session.end` is an event heard by mods, the plugin code that extends Claude Code. Claude Code 2.1.333, released November 30, 2026, began raising it in two more situations. One was when Claude Code restarts itself, as it does on `/tui`. The other was when the mod's plugin is turned off or uninstalled, a case that carried the new reason `unload`.